`use_cache` requires web fetch version `web_fetch_20260309` or later, and `response_inclusion` requires `web_fetch_20260318` or later. Both are optional parameters in the Claude API, and neither belongs to the basic `web_fetch_20250910` definition. The latest version, `web_fetch_20260318`, accepts the two of them. The earliest version that permits cache bypass looks like this:

```json
{
  "type": "web_fetch_20260309",
  "name": "web_fetch",
  "use_cache": false
}
```

Bypassing the cache increases latency. Microsoft Foundry deployments hosted on Azure support only the basic version, so neither parameter is available there.